Plain English is enough to tell Claude how a job should be done in a skill, a folder of instructions that Claude can follow. The author writes ordinary text and adds a few Markdown symbols, such as `#` before a heading and `-` before a list item:

```markdown
## Keep in mind

- Put anything due today first.
```

This text is saved as a plain text file in the folder that carries the skill's name. The file is named SKILL.md, as in `day-planner/SKILL.md`.